`A parameter cannot be found that matches parameter name 'fsSL'` means that Claude Code's macOS/Linux installer, the `curl -fsSL ... | bash` command, was run in Windows PowerShell. In that shell the name `curl` is an alias for `Invoke-WebRequest`, which rejects the `-fsSL` flags. The remedy is to drop the macOS/Linux command and use the installer built for PowerShell:

```powershell
irm https://claude.ai/install.ps1 | iex
```